Setting the effort level on a Claude API call from C# takes one nested initializer. Placing the value at the top level of the request parameters is wrong; it goes one level down. No wrapper object has to be built around the enum member, since an implicit conversion turns it into the `ApiEnum<string, Effort>` that the SDK uses. The container to create is `OutputConfig`:

```csharp
OutputConfig = new OutputConfig { Effort = Effort.High },
```